**Worked example: business verification on Claude**

Marta uses Claude for her company and sees a verification prompt when she tries to access a capability. Anthropic is rolling out identity and business verification for a few use cases, and access to certain capabilities is one situation in which the prompt can appear. Routine platform integrity checks and other safety and compliance measures are the others.

Because she is verifying on behalf of an organization, Marta gathers two kinds of material. For the company, she needs its legal name, its address, and its business registration number. For herself, she needs a valid government-issued photo ID as a physical document in hand, so she takes out her passport. She also keeps a phone with a camera nearby, since the flow may ask her for a live selfie.

Her first attempt fails. Verification can fail because of a blurry photo, an unreadable document, an expired ID, an incorrect registration number, or a technical issue, so she goes through those causes one at a time. The passport is current and easy to read, and the photo was sharp. Comparing her entry with the company's records, she finds that she swapped two digits of the registration number. She corrects it and tries again within the same flow, which allows multiple attempts.

Had Marta used up her attempts without being verified, her next step would have been the help form linked from the identity verification article in the Claude Help Center. The same form takes questions about the verification process and about verification data.